# How to import an existing Bundle Target into Terraform

When a Bundle is already attached to a Slack channel or workspace, the Anthropic Terraform provider can take the attachment under management through its `anthropic_beta_claude_tag_bundle_target` resource. The attachment is called a Bundle Target.

**1. Describe the attachment in configuration.** For a channel, Anthropic's example block sets three arguments: a `capp_` identifier for the Bundle, a `slch_` identifier for the channel, and the target type.

```terraform
resource "anthropic_beta_claude_tag_bundle_target" "example_beta_claude_tag_bundle_target" {
  bundle_id        = "capp_011CZkZjLP1cWxj5EtMmdgbq"
  slack_channel_id = "slch_01SvpyRQK3nN6eH9uhRA7n1q"
  type             = "slack_channel"
}
```

**2. Run the import.** The import ID has two parts separated by a slash, in the form `<bundle_id>/<target_id>`.

```shell
terraform import anthropic_beta_claude_tag_bundle_target.example_beta_claude_tag_bundle_target '<bundle_id>/<target_id>'
```

**3. Know the read-only attributes.** The resource has two, both strings, and neither is set in configuration. The `created_at` attribute holds the time the Bundle was attached. The `id` attribute holds the Bundle Target's identifier, which starts with `btgt_`.

**4. Read the `id` correctly.** The value is opaque, so it is best used whole. It has two documented properties. Every Bundle Target has a different one, and a given pairing of Bundle and target always produces the same one. Detaching the Bundle and attaching it again to the same target does not alter the identifier, so a matching `id` cannot tell you whether an attachment was ever interrupted.